**Subagent settings as a separate search axis**

Subagent settings, meaning the model and effort level used by subagents, get an axis of their own when a measured latency search covers a Claude API task that runs subagents. That axis is explored by the same method as the main model's, on the same eval. The cost limit per task is not divided between the main model and the subagents. It is applied to the whole configuration, subagents included.